Residents of a housing co-op ask a bot about the bylaws, and each reply cites the relevant clause. After learning that second-opinion passes inflate the cost of every answer, the developer starts deleting anything that resembles one, including a string match that confirms each quoted clause exists.

That string match can stay. For a Claude Managed Agents (beta) agent answering one question at a time, the discouraged passes are those that use another agent, session or model call to redo or grade the answer. A check in application code that calls no model, such as confirming each cited quote appears word for word in the bylaws, is fine. An answer that fails it may be sent back to the same session, a few times at most.

An advisor that the agent consults mid-turn is likewise outside the rule; adopting one is a separate choice.